A .NET application can hand an MCP server's tools straight to a Claude API chat request by combining the Anthropic C# SDK with the MCP C# SDK (`ModelContextProtocol`). The `AnthropicClient` is first exposed as an `IChatClient`. The code then connects to the server's endpoint, copies its tool list into `ChatOptions`, and sends a prompt with those options:

```csharp
using Anthropic;
using Microsoft.Extensions.AI;
using ModelContextProtocol.Client;

AnthropicClient client = new();
IChatClient chatClient = client.AsIChatClient("claude-opus-5-6")
    .AsBuilder()
    .UseFunctionInvocation()
    .Build();

McpClient server = await McpClient.CreateAsync(
    new HttpClientTransport(new() { Endpoint = new("https://learn.microsoft.com/api/mcp") }));
ChatOptions options = new() { Tools = [.. await server.ListToolsAsync()] };

Console.WriteLine(await chatClient.GetResponseAsync("Tell me about IChatClient", options));
```

The class that supplies the tools is `McpClient`, from `ModelContextProtocol.Client`.